**Our Claude Desktop Salesforce connection was set up a while ago by someone who left. How can I tell whether it's the beta?**

Check the URL in the managed MCP server entry, the admin-defined entry that connects Claude Desktop to Salesforce's hosted MCP server. If that URL ends in `headless-360`, your organization set up Salesforce's beta. The current production server uses `https://api.salesforce.com/platform/mcp/v1/platform/headless` instead.

Where to look depends on how you manage Claude Desktop. In the Enterprise Admin Console, go to claude.ai → **Organization settings**, open **Connectors** under **Desktop 3P**, and find the entry under **Managed MCP servers**. With MDM or a bootstrap server, look in the `managedMcpServers` key. A `headless-360` entry needs to be migrated before March 8, 2027, the day Salesforce retires that server.